To build a virtual camera that sends custom video into a Zoom meeting from Windows, a developer writes a C++ class with five overridden callbacks covering setup, property changes, starting, stopping and teardown: `onInitialize`, `onPropertyChange`, `onStartSend`, `onStopSend` and `onUninitialized`. The header to include is shown below, and the Zoom Meeting SDK interface the class derives from is `IZoomSDKVideoSource`. The Zoom plugin in anthropics/knowledge-work-plugins names its version of the class `ZoomSDKVideoSource`.

```cpp
#include <rawdata/rawdata_video_source_helper_interface.h>
```